A team lead reviewing her group's Claude Managed Agents setup notices that one custom tool has no permission rule in the Terraform data. She wonders whether the lookup failed or whether the tool is somehow blocked.

Neither conclusion follows. In the `anthropic_beta_agent` data source of Anthropic's Terraform provider (`anthropics/anthropic`, public beta), `tools.custom.permission_policy` is the permission policy for a custom tool, and the schema says that it "Can be absent when none was set, which means always_allow." A missing policy shows that nobody set one, and the tool then has the `always_allow` policy.

When the policy is present, its read-only nested attributes are `always_allow`, `always_ask` and `auto`. Her review should count a custom tool with no `permission_policy` together with the tools whose policy is `always_allow`.